Three models are ruled out as advisors once a Claude API application runs on Claude Sonnet 5.5, the still-served previous Sonnet. One is its own predecessor, Claude Sonnet 5, and the other two are Claude Opus 4.7 and Claude Opus 4.8. A migration to Sonnet 5.5 therefore includes checking which model is configured as the advisor in the advisor tool.